A `401` `authentication_error` reading only `Authentication failed`, returned when an Azure managed identity exchanges its Microsoft Entra token for a Claude API access token, can come from token lifetime. Managed identity tokens span as much as 24 hours from `iat` to `exp`, while the Anthropic federation issuer accepts 1 hour by default. Requesting a fresher token does not help, because Azure caches the token per resource for the whole window and cannot be forced to refresh early. The fix is on the issuer: set `max_jwt_lifetime_seconds: 86400`.